The Code Modernization plugin can be scripted with `claude -p`, Claude Code's headless mode. Long steps run as background workflows, and a headless session stops waiting for background work after 10 minutes. This setting lets `extract-rules`, `harden` and the other fan-out steps finish:

```
CLAUDE_CODE_PRINT_BG_WAIT_CEILING_MS=0
```

A step's approval gate is answered by resuming the session with `--resume`.